**Severity levels in the customer-escalation skill, and how fast does each need attention?**

Anthropic's customer-support plugin gives its customer-escalation skill three levels: Critical, High and Medium. Critical means production is down, data is at risk, there is a security breach, or multiple high-value customers are affected, and it needs immediate attention. High means major functionality is broken, a key customer is blocked, or an SLA (service level agreement) is at risk, and it needs same-day attention. Medium covers a significant issue that has a workaround, with important but not urgent business impact, and it needs attention this week.